An allow entry in a Claude Tag Bundle is a domain rule that lets Claude reach a host, but it can take access away when the environment (the sandbox that Claude works in) already allows that host. For example, it can break client certificates or refuse `POST` requests. To keep a method or port working, list it in the entry's match fields. Entries are created with the Claude Tag API, in beta for Claude Enterprise organizations only.